A video producer has years of large attachments in Claude Desktop and wants to pack everything into one file to carry to her new computer. She needs to know whether it will all fit.

The export in Claude Desktop on third-party (3P) saves a user's data to a zip file that is imported on the new device. It holds up to 20 GB of data and 5,000,000 files. Past either limit, it leaves out whole sets of files: all of a project's files, all of a session's attached files, or all of a session's output files, starting with whichever set is largest in total. It can also leave out a whole design or slide deck, which the export's last screen lists.

If she has more than 20 GB or 5,000,000 files, she should ask her administrator to copy her data to the new device instead.